**Saving replies that the client never resends**

It can seem pointless to record Claude's answers locally when the Messages API is holding the conversation and follow-up requests leave those answers out. The copy matters once the server can no longer continue: the only way back is to resend everything, and the client supplies it. Since a response never reveals whether its turn was stored, the client cannot tell ahead of time when this will be needed. Keep all messages, and write the resend logic, known as replay, from the start of any integration that uses message threads (beta).